You fetch the initial tokens, and Anthropic keeps them fresh: that is the division of work for OAuth-based MCP servers in Claude Managed Agents (beta). Each MCP server has its own way of issuing the first access and refresh tokens, and its documentation is the place to find it. Renewal starts once the tokens sit in a vault, Anthropic's managed credential store, as an `mcp_oauth` credential. The field that tells Anthropic where to renew is `refresh.token_endpoint`, for example `https://api.notion.com/v1/oauth/token` in a Notion credential.